# Availability and coverage are separate questions

When the Primary Owner of a HIPAA-ready Claude Enterprise organization applies the HIPAA configuration to Claude Code (local mode) and Claude Cowork (local mode), each feature has two properties. Availability says whether members can use it. Coverage says whether Anthropic's Business Associate Agreement (BAA) applies to it. An Owner can often change the first property, and doing so doesn't turn an uncovered feature into a covered one.

Claude in Chrome shows the pattern. It starts off, an Owner can turn it on in Organization settings > Claude in Chrome, and it sits outside the BAA even then. Claude Design (claude.ai/design) and Claude Science, which is in beta, behave the same way: both are off until an Owner enables them in Organization settings, and neither is covered.

Other features have no switch. Claude Tag, the product that works in Slack, is not available while the configuration is applied, and the BAA doesn't cover it either.

Most features that send session content out of Claude Code or Cowork are also unavailable. Members can't publish or share artifacts, including by public link, and they can't export a session transcript from Claude Desktop or upload files from a Claude Code session to their Claude account. Feedback, bug reports, ratings and surveys are unavailable, and so are crash and error reports to third-party tools. OpenTelemetry export is the exception that stays available, and the BAA doesn't cover it.